Mei's draft AI rules for her immigrant-owned business association open with eighteen prohibitions, and a colleague who read it said it made her afraid to ask anything. The second section of a nonprofit's AI use policy for Claude (Team or Enterprise) sorts uses into three groups: what is encouraged, what needs a conversation first, and what is off-limits. The content comes from the staff check-in, the anonymous three-question form sent before drafting. Mei should reorder her draft to lead with what she wants staff to use Claude for and cut the not-permitted list down to a few items. A long list of limits reads as a warning, and staff then stop using the ask-first route, in which they bring a higher-stakes use case to the policy owner before starting.